**Q: When people say they "check Claude's work," they just mean skimming it for obvious mistakes, right?**

Anthropic's researchers expected that too, but their interviews with 129 Claude Academy participants showed otherwise. In the Education Report "How people check Claude's work," the most commonly reported practice was verifying Claude's output against something external: source documents, official docs, the person's own data, another person, or another AI. Of those interviewed, 51% described doing this, and 10% of the checkers went further by combining several independent checks.

A read-through with no external validation was the minority practice, especially when the task was technical. These figures apply only to this sample, in which most respondents had used Claude daily for six months or longer.